**How Claude Tag authenticates with an `oauth2_jwt_bearer` credential**

The Claude Tag API is in beta and is open to Claude Enterprise organizations only. Through it, an administrator can add credentials to a Claude Tag Bundle: secrets that Claude Tag attaches to Claude's matching requests. One of the four types the API can add is `oauth2_jwt_bearer`. Claude Tag signs a JSON Web Token (JWT) with RS256, trades it for an access token in the way RFC 7523 describes, and places that token in the `Authorization` header of Claude's request.

The `auth` object needs four fields besides `type`. `private_key` is the secret, an unencrypted RSA private key in PEM format. `token_endpoint` is the HTTPS URL that performs the exchange, and it may not contain an IP address, username, query or fragment. `issuer` and `audience` supply the JWT's `iss` and `aud` claims. Three fields are optional: `subject` for the `sub` claim, `scope` for the `scope` claim, and `jwt_lifetime_seconds`, an integer that defaults to 300.

Claude Tag makes the exchange call itself, so the token endpoint's host does not have to appear in `allowed_hosts`, the list of hosts that get the credential. A token response that carries an `instance_url`, as Salesforce's does, adds a condition: the access token goes only to the host of that URL. Unless that host is in `allowed_hosts`, no request receives the token.

The `scope` value travels inside the JWT and nowhere else. A service that does not read the scope from the JWT can issue an access token with broader or narrower access than the credential asked for.